`client.beta.organization.telemetryDestinations.test` is a beta method of the Anthropic TypeScript SDK that tests an organization's telemetry destination. The destination is chosen by the first argument, `destinationID`, and an object of request parameters comes second. The call is sent as POST /v1/organizations/telemetry_destinations/{destination_id}/test, and its return type is `BetaTelemetryDestinationTestResponse`. The snippet uses `client` for an SDK client.

```ts
const result = await client.beta.organization.telemetryDestinations.test(
  destinationID,
  { ...params },
);
// BetaTelemetryDestinationTestResponse
```